**Race conditions keep biting us. What would a subagent dedicated to hunting them look like in Claude Managed Agents?**

Define a read-only concurrency reviewer. In Claude Managed Agents (beta), its `description` tells the lead agent that it covers race conditions, deadlocks, lost updates and retry/idempotency bugs. Its `system` prompt confines it to the files it is pointed at, lists what to look for, and fixes the report format, including a plain statement when it finds nothing. With the Python SDK:

```python
reviewer = client.beta.agents.create(
    name="Concurrency reviewer",
    description="Read-only reviewer for race conditions, deadlocks, lost updates, and retry/idempotency bugs. Give it the changed file paths and the invariants that must hold; it reports findings with file:line evidence. Spawn several on the same change for independent reviews.",
    model="claude-sonnet-5-6",
    system="Review only the files you are pointed at. Look for concurrency bugs: unsynchronized shared state, lock ordering, non-atomic read-modify-write, retries without idempotency. Report each finding as file:line, the interleaving that triggers it, and a suggested fix; say plainly if you found none.",
    tools=[{"type": "agent_toolset_20260401", "default_config": {"enabled": False, "permission_policy": {"type": "auto"}},
            "configs": [{"name": n, "enabled": True} for n in ("read", "glob", "grep")]}],
)
```

Enabling only `read`, `glob` and `grep` makes the agent read-only.